A landscaping contractor, Rosa, wants her client proposals to come out the same way every time, and she wonders whether that choice will also change the morning call lists she reads in chat.

It will not. In Anthropic's Small Business plugin, in the GitHub repository anthropics/knowledge-work-plugins, the file `small-business/shared/document-format.md` sets a plugin-wide document format preference. Its scope is skills that hand the owner a document meant to leave the conversation, such as a proposal, a job post or a hiring packet.

Dashboards, call sheets and anything else read once and acted on inside chat fall outside it. The delivery rule in `shared/artifact-style.md` already covers those, and the document format file does not change them. Rosa's proposals go out to clients, so her preference applies to them. Her call sheets keep following `shared/artifact-style.md`.